Workload identity federation on Claude Platform accepts a JWT that has a `jti` claim only once by default, and GitHub Actions tokens have that claim. The file named in `ANTHROPIC_IDENTITY_TOKEN_FILE` therefore needs a newly written JWT before each new process starts and before each token refresh. For a job that runs several `ant` CLI commands against the Admin API, a federation profile is the better fit than the federation environment variables, since it saves the access token between the commands.